**One word that appears three times**

A developer at a camping-gear rental service is turning her deploy commands into a reusable script and wonders how many variables the names need. Her Claude Enterprise MCP tunnel on Kubernetes was installed under the name `gear-tunnel`.

In a default install, `mcp-tunnel` fills three roles: the Helm name, the namespace (`-n mcp-tunnel`) and the deployment (`deployment/mcp-tunnel`). An install with another install name substitutes that name for `mcp-tunnel` in each step and command, so one variable covers all three:

```bash
NAME=gear-tunnel
helm upgrade "$NAME" \
  oci://us-docker.pkg.dev/anthropic-public-registry/charts/tunnel:<chart-version>@<chart-digest> \
  -n "$NAME" \
  -f values.yaml &&
  kubectl -n "$NAME" rollout status "deployment/$NAME"
```

The same substitution holds for related tunnel procedures she follows later. A colleague with a default install would set `NAME=mcp-tunnel`.